**Q: We already run an OTLP collector. Which keys do I need to export telemetry to it from Claude Desktop on 3P?**

Start in the Telemetry & updates category of the managed configuration for Claude Desktop on 3P (third-party deployments). The basic export keys are `otlpEndpoint` ("OTLP endpoint"), `otlpProtocol` ("OTLP protocol") and `otlpHeaders` ("OTLP headers"). `otlpAuthMode` is labeled "Collector authentication", and `otlpHeadersHelper` is the "OTLP headers helper script". `otlpResourceAttributes` appears as "Resource attributes", while `otlpDesktopLogLevel` appears as "Desktop telemetry export level". The same category holds `usageTags`, named "Tags" in the app, which has no `otlp` prefix. Every key named here also works with the Admin Console.